With a release due tonight, Marguerite can't reach her vendor's deployment tool from Claude Code. Each sign-in fails with "Issuer mismatch in authorization response", and the vendor says its repair will take a few days.

The tool is an MCP server using OAuth. Claude Code's issuer check fails the sign-in when the `iss` value in the authorization server's redirect differs from the issuer in the server's OAuth metadata. To connect while the server is being fixed, Marguerite can start Claude Code with `MCP_SDK_GENERATION=v1`, which turns this check off, and sign in again.

The workaround has costs beyond this one vendor. She loses a protection against authorization server mix-up attacks for every MCP server, and token requests can go over plain HTTP. The server-side fix is preferable: the authorization server returns the same issuer in `iss` that it advertises in its metadata.